Splitting an event's type at the dot is a workable way to route persisted Claude Managed Agents events such as `session.status_running` or `agent.message`, which are named in the `{domain}.{action}` pattern. Once a connection opts in to live previews through the beta event deltas feature, two types show up that have no domain prefix to split off. A router has to match those by their full names, `event_start` and `event_delta`.